A developer building an internal HR assistant has connected Claude to private leave-request tools. A colleague suggests dropping authorization on the tool servers, reasoning that the connection is already encrypted.

MCP tunnels on Claude Platform, a research preview on the Claude API, protect each request to a private Model Context Protocol (MCP) server with three independent layers, and each handles a different threat. Outer mutual TLS (mTLS) between Anthropic and the transport provider, combined with IP validation, keeps unauthorized clients from reaching the tunnel. Inner TLS, which runs from Anthropic's back end to the proxy in the company's network, prevents the transport provider or any network intermediary from inspecting payloads. OAuth on each MCP server guards against unauthorized use of MCP tools by traffic that has already authenticated to the tunnel. The colleague's plan would remove that third protection, so OAuth stays on every server.